**My integration already holds a Compliance Access Key with every scope ticked. The next feature is showing the text of a flagged message. Am I covered?**

Not by that key. To read a flagged message through the Claude Compliance API, you use an access token instead of a key. The requirement is about the kind of credential, so selecting more scopes on the Compliance Access Key (`sk-ant-api01-...`) isn't the fix, and neither is switching to a Console Admin API key (`sk-ant-admin01-...`).

Keep the Compliance Access Key for what it is used for, such as the Activity Feed, chats, files, projects and sessions, and design the flagged-message feature around an access token as a separate credential.